Sessions created by scheduled deployments (timed agent runs) are not archived by a self-hosted Claude Managed Agents server when their runs finish. On Kubernetes, every such session holds on to a volume of 10 GiB, unless you have changed `sandbox.workspace.size`. The volumes accumulate until you free them. With the 10 GiB size, a schedule that fires every hour creates 24 sessions a day and therefore adds 240 GiB of storage daily.